# Choosing between a gateway and Code Mode

A direct connection is what lets you use Claude Code's experimental Code Mode (tool calls run from JavaScript) when a gateway blocks it. Take out the gateway's settings and its key; you don't have to give up `HTTPS_PROXY`. Not everyone can do this. If the gateway came from your administrator, if you depend on it, or if you're on Claude for Government, turn Code Mode off, which stops the notice. The notice in question carries the reason `it isn't offered yet through a gateway or proxy`.